**Reading an agent's web search settings in Terraform**

To see how web search is configured on a Claude Managed Agents agent, a Terraform configuration can read five values: the Boolean `enabled`, the string lists `allowed_domains` and `blocked_domains`, the `permission_policy` for tool execution, and the approximate `user_location` for localizing results. The Anthropic Terraform provider, which is beta pre-release software, exposes these as read-only attributes of its `anthropic_beta_agent` data source. They are grouped in one block at this path:

```
tools.agent_toolset_20260401.configs.web_search
```